**Claude Cookbook: "Multiagent: coordinate a specialist team"**

"Multiagent: coordinate a specialist team" is a Claude Cookbook recipe published on May 3, 2026. It demonstrates the multi-agent coordinator pattern in Claude Managed Agents, which is in beta. A single coordinator agent directs several specialist subagents, and the team is declared through the coordinator's `multiagent` config. In the worked example the specialists are a web-search researcher, a file-reading librarian and a rules-based pricer. The coordinator decides the order in which they run, collects what they report, and writes the finished sales proposal itself.